A game studio runs player support on Claude and keeps the retained data in its own Amazon S3 bucket. Its infrastructure engineer assumes that Anthropic's reading role can browse the whole bucket, and starts drafting extra rules to fence it in.

The Enterprise Frontier Safeguards (EFS) CloudFormation template already limits that role, and its policies are not to be edited after deployment. `anthropic-efs-${RoleDigest}-read` (`RoleDigest` is the stack's 20-character name component) may call `s3:GetObject` and `s3:GetObjectVersion` only under `slab/`, `media/`, `slab-manifest/` and the same folders under `safeguards-data/`. Listing with `s3:ListBucket` and `s3:ListBucketVersions` is held to those folders by a condition:

```yaml
StringLike:
  s3:prefix: ["slab/*", "safeguards-data/slab/*", "media/*", "safeguards-data/media/*", "slab-manifest/*", "safeguards-data/slab-manifest/*"]
```

On the bucket key the role has `kms:Decrypt` alone. Its policy grants no writes or deletes, and nothing under `transcripts/` or the review folders.